**Comparison: Lookup Tools and Action Tools in the Pipe17 Connector**

Pipe17 is an order management system (OMS) for brands and third-party logistics providers (3PLs), and its connector in the Claude marketplace lets users search, analyze and act on orders, inventory and fulfillments there. The tool names in the connector's listing fall into two kinds: those that begin with `get-`, and those named for an action on an order.

| Group | Listed tools |
|---|---|
| Acting on orders | `cancel-order`, `create-sales-order`, `fulfill-order` |
| Looking up orders | `get-order`, `get-orders`, `get-order-by-external-id`, `get-order-routing` |
| Looking up fulfillments and shipping | `get-fulfillment`, `get-fulfillments`, `get-fulfillments-by-order`, `get-shipments-by-order`, `get-shipping-request` |
| Looking up products and stock | `get-product`, `get-products`, `get-product-variants`, `get-inventory`, `get-location` |
| Looking up customers | `get-customer`, `get-customers` |
| Looking up exceptions and configuration | `get-exception`, `get-automation`, `get-integration`, `get-schema-mappings`, `get-schema-mapping-context` |

Several subjects appear under both a singular and a plural name. Orders have `get-order` and `get-orders`, fulfillments have `get-fulfillment` and `get-fulfillments`, products have `get-product` and `get-products`, and customers have `get-customer` and `get-customers`. Two names end in `-by-order`: `get-fulfillments-by-order` and `get-shipments-by-order`.

The first row corresponds to the connector's ability to change records. Creating a sales order, canceling an order and recording a fulfillment are among the actions that the listing says Claude can take, and the three action tools are named for those operations. The `get-` rows correspond to the reading side of the connector, where Claude retrieves information from the user's Pipe17 account.